**Troubleshooting: enabling and sharing skills in Claude**

Skills give Claude specialized knowledge and workflows. These entries cover setup and sharing problems.

**Skills aren't working on a Free, Pro, Max, or Ultra plan.** Go to Settings > Capabilities and verify that Code execution and file creation is on; the updated Settings layout labels it Create and edit files. Then check that the individual skill is toggled on.

**Skills aren't available on a Team or Enterprise plan.** Both Cloud code execution and file creation and Skills must be enabled on the "Policy" tab of Organization settings > Plugins & skills. Team plans have this on by default, while Enterprise owners must check it. With HIPAA readiness or another regulated configuration, skills and skill sharing are off by default, and an admin can enable them.

**There is no "Share" button.** Sharing exists on Team and Enterprise plans, and the button appears only after an owner enables at least one sharing toggle on that same "Policy" tab. Skill sharing defaults to on for Team plans and for Enterprise plans with no skills preference set. The toggle for sharing with groups, which is Enterprise only, defaults to off. Where custom roles are in use, your role also needs the Share skills with groups capability. Ask your organization owner if the option is missing.

**A group can't be selected.** Sharing starts from the three-dot menu (...) beside a skill you created: select "Share," pick recipients, and click "Share." Specific people are entered by name or email. A group requires an Enterprise plan, the Share with groups toggle, and a group the organization has already set up.

**A recipient sees the skill grayed out.** This is expected until the recipient enables it. On Enterprise plans only, a skill shared with specific people may arrive already turned on.